A museum network's status board has shown "not found" for one member organization five days straight, though the same call succeeded all last month. More retries change nothing.

When an organization has returned a 200 from the Security posture endpoint of Claude Platform's Compliance API and then returns a 404 on several runs in a row, it needs a person, once. Ask someone with access to the Security posture page whether the page was turned off for that organization. If it was not, contact your Anthropic representative. The organization might have been deleted, or your access, Security posture, or the endpoint might have ended for it. This differs from an organization that the endpoint does not serve, which returns a 404 on every run. Keeping a list of the organizations that have returned a 200 lets the board tell the two cases apart.